A real estate agent has two similar sets of packaged instructions turned on in the Claude desktop app, one for listings and one for open-house flyers. She isn't sure whether she has to call them up by some command, and today she wants to be certain the flyer version is the one used.

Those packages are skills, directories of instructions, scripts, and resources for specific tasks, and there are two ways to use them in a conversation in claude.ai or the desktop app. The first needs no command: she describes her task, and Claude loads a skill that is turned on when the task matches that skill's description. The second puts the choice in her hands. She types `/` in the message box and selects the skill, which suits today's flyer, where the two descriptions are close.